**Q: I'm writing parsing code before I've run anything. What does the Pinecone query response look like in the Claude Cookbook's RAG recipe?**

In "Retrieval-augmented generation using Pinecone" (Claude Cookbook, February 18, 2024, Python), the call `index.query(vector=question_embed.embeddings, top_k=5, include_metadata=True)` returned three top-level keys: `matches`, `namespace` and `usage`. Each entry in the `matches` list had an `id`, `metadata`, a `score` and a `values` list that was empty. The `namespace` was an empty string, and `usage` reported `read_units` of 6 for that `top_k=5` query. Shortened to the first match, with the description cut off, it looked like this:

```python
{'matches': [{'id': 'description_1771',
              'metadata': {'description': 'Product Name: Scientific Explorer ...'},
              'score': 0.772703767,
              'values': []}],
 'namespace': '',
 'usage': {'read_units': 6}}
```